**`fork` versus `params`: request options**

`thread.fork()` and `thread.params` both let a Claude SDK message thread helper seed another thread (message threads are in beta and keep a conversation on the server between requests). They treat request options differently. A fork carries over three things: conversation, fields and request options. The params carry two, the fields and the full conversation, so code that creates a helper from them has to pass the request options a second time. Only the Ruby SDK includes request options in its params.

| | Conversation | Fields | Request options |
| --- | --- | --- | --- |
| `thread.fork()` | yes | yes | yes |
| `thread.params` | yes | yes | Ruby only |